**Handover memo: the invoice-reconciliation agent**

Before you take over this service, here are four rules our code follows. The agent calls Claude through the Messages API with message threads, a beta feature (header `message-threads-2026-08-12` on every request) that keeps the conversation on the server for a short time. The first request creates the thread with `"thread": {"type": "create"}`. Later continue requests send only new messages. Several of our tools are async: a call can still be running while the conversation moves on, and its output arrives in a later request as a *late result*.

**Tool list.** The wait tool that async conversations use is in the create request's `tools` from the start. Don't try to introduce it mid-thread, because a continue request may not send `tools` at all; even `null` gets a 400.

**Message order.** When a reconciliation job finishes, its late result goes into the first message of the continue request. If we also tell Claude something in that message, the text follows the result.

**The 404 path.** Each continue request that carries a late result is wrapped in handling for a 404 with error code `thread_not_found`, and the handler replays the conversation from our stored copy. You may be tempted to skip the handler when the thread answered a moment ago. Keep it, because this error can come back on a thread that was just used.

**Failed helper calls.** One worker uses the SDK's thread helper. If a call to the helper fails before a response begins, which includes an API error, the helper discards the messages we passed to that call. The worker therefore holds on to each outgoing batch until a response starts, and submits it again after such a failure.